A subagent's call that waits on you, in a Claude Managed Agents (beta) session with async tools and more than one thread, involves two streams. The call itself reaches the primary thread's stream immediately. A result that the server writes for that call goes elsewhere: it appears on the subagent's stream. A client should therefore not expect a server-written result to sit next to the call on the primary thread's stream.